**Q: Where does the Claude Agent SDK for Python manage the CLI process and parse messages?**

Both jobs are handled under `src/claude_agent_sdk/_internal/`, the directory that the CLAUDE.md file of anthropics/claude-agent-sdk-python describes as holding internal implementation details. It sits inside the main package, `src/claude_agent_sdk/`, and CLAUDE.md names two files in it:

- `transport/subprocess_cli.py` does CLI subprocess management.
- `message_parser.py` contains the message parsing logic.

Written out in full, the paths are `src/claude_agent_sdk/_internal/transport/subprocess_cli.py` and `src/claude_agent_sdk/_internal/message_parser.py`. The subprocess code is one level deeper, in the `transport/` subdirectory, while the parser is directly inside `_internal/`.